A property management firm has an agent that pulls maintenance records from an internal database. The developer notices that bulky query results are being kept, and has begun writing a proxy that trims each one before it reaches the agent's server.

Self-hosted Claude Managed Agents already has a setting for this. The database tools come from a Model Context Protocol (MCP) server, which gives agents tools for working in other systems. The self-hosted server stores up to 8 MiB of each MCP tool result. To make it store less, lower `mcp.max_result_bytes` in the MCP server settings.

For the goal of storing less, that setting replaces the home-made proxy. It also suits bulky results, because long ones are shortened and the model might read only part of them. Responses over 8 MiB are a separate case: the server refuses them, and the model reads an error.